A developer who moves from the Anthropic Python or Go SDK to the Ruby SDK may look for a way to hand the client a custom HTTP client, as `http_client` does in Python and `option.WithHTTPClient()` does in Go. Replacing the HTTP client at client creation works unless you use Ruby. What the Ruby SDK provides is a `proxy` option, which is passed to `Anthropic::Client.new`.